Turning `projectCoordinatorEnabled` off again in Claude Desktop on third-party (3P) leaves users' projects and tasks in place. Each project chat, where Claude had been starting and reading threads, becomes read-only and displays **Project chats are turned off**. A thread already at work continues. The project's scheduled tasks also keep running; to halt them, an administrator sets `scheduledTasksEnabled` to `false`, which stops all scheduled tasks rather than only that project's.